Whether figures are in $ thousands or $ millions has to be clearly labeled in the workbook. Key cells also need named ranges, rows should be grouped so that they collapse, headers and labels should be clear, borders and shading proper, and the blue/black/green text color coding consistent throughout. Those six points are the Professional Formatting standard applied to the Excel financial model in Task 2 of the initiating-coverage skill, which belongs to the equity-research plugin of Anthropic's GitHub repository anthropics/financial-services.